The Intuition Pumps reference, which belongs to the scientific-problem-selection skill in Anthropic's Bio-Research plugin, is built on one framework for how science is done. According to that framework, most biological and chemical science projects involve "perturbing a system, measuring it, and analyzing the data". The reference uses this view to guide users through structured ideation with systematic prompts called intuition pumps. The claim covers most such projects, not every one.